**I plan to install several of Anthropic's claude-for-legal plugins. Is it true that I only have to describe my company once?**

Yes, the plugins share a company profile at `~/.claude/plugins/config/claude-for-legal/company-profile.md`. The cold-start-interview skill in the ai-governance-legal plugin looks for that file. If it exists, the skill shows a one-line confirmation and, once you confirm, skips the company questions and moves to the plugin-specific ones. If the file is absent, the skill asks the company questions and writes the shared profile following the template at `references/company-profile-template.md` in the plugin root. The other legal plugins can then read the profile and skip those questions.